**Going back to an older conversation, not the latest one**

Fatima, a freelance web developer, had three Claude Code conversations this week: a checkout bug on Monday, a styling pass on Wednesday, and a quick question this morning. The client has just reopened the checkout bug. `claude --continue` would return her to the most recent session in the directory, which is the wrong one.

Claude Code gives her two ways to choose a past session herself. From the shell, she can pick from a list:

```bash
claude --resume
```

If she is already inside a running session, she types this command instead:

```text
/resume
```

Both are possible because Claude Code saves every conversation locally. Fatima selects Monday's session and carries on from there without describing the bug a second time.